**Troubleshooting: `401` `authentication_error` when exchanging a SPIRE JWT-SVID**

**Symptom.** A workload authenticates to the Claude API with Workload Identity Federation, presenting a JWT-SVID (a signed SPIFFE identity token) from SPIRE. A healthy exchange yields an `access_token` prefixed `sk-ant-oat01-`. This one fails with status `401`, type `authentication_error` and the message `Authentication failed`.

**Find the reason.** The response is opaque and does not say why the token was denied. Open the authentication history page in the Claude Console at `platform.claude.com/keys/workload-identity?tab=history`, which shows the deny reason.

**Check the likeliest SPIRE cause.** SPIRE Server's `jwt_issuer` setting determines the `iss` claim in each token. A difference between that setting and the URL registered with Anthropic as the federation issuer is the most common SPIRE-side cause of failure.

**Read the token.** From a pod or process that the registration entry matches, fetch a JWT-SVID from SPIRE Agent and decode it:

```bash
spire-agent api fetch jwt \
  -audience https://api.anthropic.com \
  -socketPath /run/spire/sockets/agent.sock \
  -output json \
 | jq -r '.[0].svids[0].svid' \
 | jq -rR 'split(".")[1] | gsub("-";"+") | gsub("_";"/") | @base64d | fromjson'
```

Confirm that `iss` equals the OIDC Discovery Provider URL you registered, that `sub` holds the workload's SPIFFE ID, and that `https://api.anthropic.com` appears in `aud`. If `iss` differs, bring `jwt_issuer` and the registered issuer URL into agreement. The same inspection is recommended before you first integrate an Anthropic SDK, and it applies to other SPIFFE implementations through their own CLI or Workload API client.